**Q: We want developers in Claude Code limited to the models we've approved, and we'd like to cap how much effort they can dial up. Is that possible from the Enterprise Admin Console?**

Both are possible with the **Model list** on the **Connection** page, under **Organization settings > Desktop 3P**. The `/model` command in Claude Code lists the models you put there, and developers can pick only from that list.

Each entry in the list has two more fields that Claude Code in the terminal follows. **Tier alias** makes Claude Code use that entry's model for a tier, as when a developer runs `--model haiku`. **Max effort** sets the ceiling for that model: developers can't raise its effort above the level you choose.